**What's the LiteLLM config for sending Claude Office add-in traffic straight to the Anthropic API, without Bedrock or Vertex AI?**

This `config.yaml` points a LiteLLM gateway for Claude for M365 at the Anthropic API:

```yaml
model_list:
  - model_name: claude-opus-4-7
    litellm_params:
      model: anthropic/claude-opus-4-7
      api_key: os.environ/ANTHROPIC_API_KEY

litellm_settings:
  drop_params: true

general_settings:
  master_key: os.environ/LITELLM_MASTER_KEY
```

It exposes the model name `claude-opus-4-7`, routes it to `anthropic/claude-opus-4-7`, and reads the provider credential from the `ANTHROPIC_API_KEY` environment variable. Use an API key reserved for this gateway. Set `LITELLM_MASTER_KEY` before starting the proxy, since a LiteLLM proxy without a master key accepts every request without authentication. LiteLLM is third-party software that Anthropic doesn't endorse, maintain, or audit, and this example is informational and may become outdated.